**How can I measure how much of my Claude traffic reached Anthropic without a user profile?**

*I want numbers from Anthropic's side.*

On the Claude API and Claude Models on Google Cloud (Anthropic managed), pull a usage report. Call the usage endpoint of the Usage and Cost Analytics API, which is in beta, with these parameters:

```text
group_by[]=user_profile_id
limit=1000
```

Omit `time_bucket_width` and pick a short, recent range, such as one day. Each user profile (the record for one end customer) with usage gets a row. An additional row with `user_profile_id` equal to `null` holds usage that named no profile. Page through the entire report, then compare that row's `requests` against the total for all rows.